# How to run the Spring AI Java weather server in Claude for Desktop

This procedure takes the sample MCP weather server, written in Java with Spring AI, from source code to a working connection. MCP stands for Model Context Protocol, and Claude for Desktop acts as the host that launches the server. The server speaks protocol version 2025-11-25. A client that supports only 2026-07-28 cannot connect to it.

**1. Build the JAR.** Run this command in the project:

```bash
./mvnw clean install
```

The build places `mcp-weather-stdio-server-0.0.1-SNAPSHOT.jar` in the `target` folder.

**2. Prepare the host.** Download Claude for Desktop from https://claude.ai/download. If you already have it, update it to the latest version before you continue.

**3. Open the configuration file.** Use the location for your system, and create the file if it is not there yet:

| System | Location |
|---|---|
| macOS | `~/Library/Application Support/Claude/claude_desktop_config.json` |
| Linux | `~/.config/Claude/claude_desktop_config.json` |
| Windows | `$env:AppData\Claude\claude_desktop_config.json` |

**4. Register the server.** Servers belong under the `mcpServers` key. On macOS or Linux, the entry looks like this, with the placeholder replaced by the JAR's absolute path:

```json
{
  "mcpServers": {
    "spring-ai-mcp-weather": {
      "command": "java",
      "args": [
        "-Dspring.ai.mcp.server.stdio=true",
        "-jar",
        "/ABSOLUTE/PATH/TO/PARENT/FOLDER/mcp-weather-stdio-server-0.0.1-SNAPSHOT.jar"
      ]
    }
  }
}
```

From this entry, Claude for Desktop learns that a server called "spring-ai-mcp-weather" exists. It also learns to start that server with `java -Dspring.ai.mcp.server.stdio=true -jar` followed by the path to the JAR.

**5. Save and restart.** Save the file, then restart Claude for Desktop. The app shows its MCP interface elements only when one or more servers are configured properly.